**Can I roll updated tool definitions into conversations already in progress?**

*For Claude Sonnet 5.6 I'm stripping `nullable` from our strict tool schemas. I'd like to deploy it to every session at once.*

Apply it in new conversations. Any migration fix that changes your tools runs into a check: when you send a thinking block back, the API verifies that the system prompt, tools, and messages before it are unchanged. Altered tool definitions in an ongoing conversation fail that check, and on Claude Sonnet 5.6 the Messages API request returns a "bound to a different conversation" 400 error by default.

The same care applies to other fixes that change tools, such as moving computer use from `computer_20251124` to the `computer_toolset_20260801` toolset.